**Code review: error handling and reconnects in a Managed Agents Python client**

The submitted client for Claude Managed Agents lists session history, then opens the event stream, and retries every failure identically. These comments measure it against Anthropic's reference custom tool loop (Python 3.11+, `anthropic` 2.19.0+).

**1. Client setup.** The reference uses `sessions = AsyncAnthropic(max_retries=10).beta.sessions` and calls `events.send`, `events.stream`, `events.list` and `retrieve` on it.

**2. Swap the connection order.** Enter `async with await sessions.events.stream(session.id) as stream` before iterating `sessions.events.list(session.id)`. As submitted, an event can land in the gap between the two and be missed.

**3. Sends need three outcomes.**

```python
async def send(event) -> None:
    while True:
        try:
            await sessions.events.send(session.id, events=[event])
            return
        except APIError as error:
            status = getattr(error, "status_code", None) or 500
            if status in (401, 403):
                raise
            if status < 500 and status not in (408, 409, 429):
                print(f"Send refused, so dropping it: {error}")
                return
            await asyncio.sleep(10)
```

A 401 or 403 propagates. Other refusals below 500 are abandoned because no retry alters them, as with an archived session. The remaining cases (408, 409, 429, 5xx, and a missing status read as 500) loop at 10-second intervals until delivery.

**4. Streams follow a different rule.**

```python
if 400 <= status < 500 and status not in (408, 409, 429):
    raise
```

A 404 is dropped on a send but raised on the stream side. All remaining stream errors reconnect after one second, including in-stream error events, whose status is 200.

**5. Don't reuse state after reconnecting.** Check `(await sessions.retrieve(session.id)).status` and stop if it is `"terminated"`. If not, wipe the seen event IDs, tracked calls and call states, then replay the complete history instead of trusting what the last stream delivered.